**The clock line can be added only between API calls**

The clock line is a short note such as `[elapsed 252s]` that the harness (the developer's Python code running the agent loop) appends to an agent's newest user message in the Claude Cookbook recipe "Multi-agent teams under latency pressure and budgets". It can be added only between Messages API calls. During sampling on the server, including any server-side tools run there, nothing can be injected. Until that call returns, the agent works from the last clock line it saw.